**Pre-merge checklist for a lead agent definition (Claude Managed Agents, Python SDK)**

Run through this list before merging code that creates an agent with specialist subagents. Claude Managed Agents is in beta (header `managed-agents-2026-04-01`). The `multiagent_20261001` type is unavailable on Amazon Bedrock, where the `multiagent` block accepts only `coordinator`.

```python
lead_agent = client.beta.agents.create(
    name="Engineering Lead",
    model="claude-opus-5-6",
    system="You coordinate engineering work. Delegate code review to the reviewer agent and test writing to the test agent.",
    tools=[{"type": "agent_toolset_20260401"}],
    multiagent={
        "type": "multiagent_20261001",
        "subagents": {
            "type": "enabled",
            "predefined_agents": [
                {"type": "agent", "id": reviewer_agent.id},
                {"type": "agent", "id": test_writer_agent.id},
            ],
        },
    },
)
```

1. **The specialists exist first.** A predefined agent is one you saved earlier, so `reviewer_agent` and `test_writer_agent` must be created before this call runs.
2. **The list sits in the right place.** Agents that the lead may delegate to belong in `subagents.predefined_agents`, inside `multiagent`.
3. **The system prompt assigns the work.** The list makes the specialists available, and the prompt says which job goes to which one: review to the reviewer, tests to the test agent.
4. **The versions are the ones you want.** Neither entry carries a `version`, so each locks to that agent's latest version at the moment the lead is created, or later when an update sends the list. To choose explicitly, write `{"type": "agent", "id": reviewer_agent.id, "version": reviewer_agent.version}`. A bare ID string is shorthand for the unversioned form and pins the same way.
5. **Nobody mistakes this for an allow-list.** The lead can still delegate to inline agents, which are unsaved agents it defines while delegating. It can also start dynamic workflows, which run many agents in the background for large jobs. Both stay on until you turn each one off.